**Q: Am I right that for I420 video the two color buffers are each a quarter the size of the brightness buffer? I'm sizing them for the Zoom Video SDK.**

Yes. In a YUV420 (I420) frame, the Y plane holds brightness and takes width × height bytes. The U and V planes hold color, and each is half the width and half the height of the frame, which makes each one a quarter of the Y plane's size. The Send Raw Video example for Windows in the Zoom plugin, from Anthropic's knowledge-work-plugins repository, allocates three separate buffers on that basis:

```cpp
size_t ySize = m_width * m_height;
size_t uvSize = ySize / 4;

char* yBuffer = new char[ySize];
char* uBuffer = new char[uvSize];
char* vBuffer = new char[uvSize];
```

It frees all three with `delete[]` once the send loop ends.